A developer at a consulting firm is tired of checking an agent's report, pointing out gaps and prompting again. He would rather describe what a finished report looks like once. For other jobs, he still wants to steer each turn himself.

Claude Managed Agents, which Anthropic describes as purpose-built for Claude, supports both styles. In the first, the developer defines outcomes and success criteria, and Claude self-evaluates and iterates until it gets there. Anthropic's announcement of April 8, 2026 listed this feature as available in research preview, with access by request. In the second style, Managed Agents supports traditional prompt-and-response workflows, which Anthropic offers for cases where the developer wants tighter control.